An engineer at a property management company built an agent that investigates maintenance requests by calling tools over several turns. She heard that asynchronous processing is half price and wants to move the whole agent onto it.

The Batch API on the Claude API processes requests asynchronously within 24 hours at 50% off, but its requests are single-shot. There is no mid-batch tool loop, meaning the back-and-forth of tool calls and results cannot happen inside a batch. The tool-using agent loop is therefore not the part to batch.

What fits is a step that needs one request and one answer, such as an initial triage or classification pass. She can batch a short read of every maintenance request that is not time-sensitive, let that pass decide which ones need the agent at all, and run the agent synchronously on those.